**When the first piece of the reply is not the verdict**

Lena screens guestbook entries for a small museum's website with a Python script that calls the Claude API. Her script grabs the first item in the reply and treats it as the verdict, and she has noticed that this item is not always the answer she asked for.

A response holds a list of content blocks in `response.content`, each with a type. The Claude Cookbook recipe "Building a moderation filter with Claude" (published March 3, 2024), which uses `claude-haiku-5-5` with Anthropic's Python SDK, reads them by type because the response may start with a thinking block:

```python
response = client.messages.create(
    model="claude-haiku-5-5",
    max_tokens=1024,
    output_config={"effort": "low"},
    messages=[{"role": "user", "content": prompt}],
)
label = "".join(block.text for block in response.content if block.type == "text").strip()
```

Here `client` is an `Anthropic()` instance and `prompt` is the filled-in moderation prompt. The last line keeps only blocks of type `"text"`, joins them and strips surrounding whitespace, which leaves Lena with "ALLOW" or "BLOCK".